A marketing operations analyst has inherited an account from a colleague who changed teams. She wants to know what is running, what was halted, which unfinished items were left behind, and whether the channel setup has problems.

The account is in Adobe Journey Optimizer (AJO), and the Claude marketplace listing for the Adobe Journey Optimizer plugin describes four tasks that match her questions. It says users can check journey and campaign statuses, surface stopped or orphaned drafts, spot channel configuration issues and review their orchestration portfolio. Statuses tell her what is running, the drafts task covers halted and abandoned work, and the configuration task covers the channel setup. The portfolio review gives the wider view.

She selects "Add to Claude" on the listing and asks about each item from Claude. One condition belongs in her handover notes: the listing says the AJO MCP server is in beta.